**Q: Just curious, does the Webflow plugin for Claude list tools for things other than page design, like the CMS, forms or webhooks? What are they called?**

It does. The Webflow plugin for Claude lists 24 tools in total, and these eleven are among them:

- `data_cms_tool`
- `data_analyze_tool`
- `data_agent_instructions_tool`
- `data_comments_tool`
- `data_enterprise_tool`
- `data_forms_tool`
- `data_localization_tool`
- `data_scripts_tool`
- `data_sitemap_tool`
- `data_sites_tool`
- `data_webhook_tool`

Each of the eleven starts with `data_` and ends with `_tool`. The three topics you named appear in `data_cms_tool`, `data_forms_tool` and `data_webhook_tool`. Watch the similar spellings of `data_sitemap_tool` and `data_sites_tool`, which are two distinct entries in the plugin's tool list on the Claude marketplace.